Before a Monday governance meeting, Rohan needs to see at a glance which of his insurer's AI tools are due for another look soon. Running the ai-inventory skill of the ai-governance-legal plugin (in Anthropic's claude-for-legal repository) with `list`, or with no argument, produces a compact table like this sample row:

| ID | Name | Owner | Status | EU nexus | Role | Tier | Next review |
|----|---|---|---|---|---|---|---|
| sys-001 | Resume screening | HR / Jamie | in_production | yes | deployer | high_risk | 2026-08-01 |

EU nexus marks whether the system is connected to the EU/EEA, while role and tier are its EU AI Act classifications. Under the table come counts by tier and the line "N systems flagged for review within 30 days." The skill also has Claude offer a full dashboard that filters by status, tier, EU nexus or owner.